**Cowork appears although it was switched off**

A retail chain's desktop administrator turned Cowork off by setting `coworkTabEnabled` to `false` and never set `desktopHome`. The chain runs Claude Desktop as a third-party (3P) deployment on its own provider setup. In mid-November, store managers report that the app opens with Cowork on.

A breaking 3P change in Claude Desktop v4.4212.0 (2026-10-29) explains it. The release changed an unset `desktopHome` to read as `standard` at launches after 12:00 PM PT on November 10, 2026. Unified Claude then opens with Cowork on, even where `coworkTabEnabled` is `false`.

The setting to manage is `desktopHome`, set explicitly. Version v4.16336.0 (2026-11-03) deprecated `coworkTabEnabled`, named `desktopHome` as its replacement, and announced that the app stops reading the old key at 12:00 PM PT on December 17, 2026.